`client.Beta.Organization.Analytics.UsageReport.List` retrieves an organization's usage report in the Anthropic Go SDK (anthropic-sdk-go), where it is a beta method. Its arguments are a context and an `anthropic.BetaOrganizationAnalyticsUsageReportListParams` query, and the HTTP request is GET /v1/organizations/analytics/usage_report. The result is a `*pagination.ReportPageCursor` of `anthropic.BetaAnalyticsUsageReportTimeBucket` items, returned with an error.

```go
client.Beta.Organization.Analytics.UsageReport.List(ctx context.Context, query anthropic.BetaOrganizationAnalyticsUsageReportListParams) (*pagination.ReportPageCursor[anthropic.BetaAnalyticsUsageReportTimeBucket], error)
```